`JsonValue.from(value)`, from the `com.anthropic.core` package, wraps the value of each schema keyword when the Claude Java SDK builds a raw JSON schema for structured outputs (responses that follow the schema). Every wrapped value is attached to `JsonOutputFormat.Schema.builder()` with `putAdditionalProperty`. Anthropic's example uses a `LinkedHashMap<String, Object>` for `"properties"`, a `List.of(...)` for `"required"` and `false` for `"additionalProperties"`.

```java
Map<String, Object> properties = new LinkedHashMap<>();
properties.put("email", Map.of("type", "string"));

JsonOutputFormat.Schema schema = JsonOutputFormat.Schema.builder()
    .putAdditionalProperty("type", JsonValue.from("object"))
    .putAdditionalProperty("properties", JsonValue.from(properties))
    .putAdditionalProperty("required", JsonValue.from(List.of("email")))
    .putAdditionalProperty("additionalProperties", JsonValue.from(false))
    .build();
```